**Update Workspace Member: HTTP method and URL**

Update Workspace Member, the beta Claude API organization endpoint that sets a User's role in a Workspace, uses the POST method on the host `https://api.anthropic.com`. Its path is:

```
POST /v1/organizations/workspaces/{workspace_id}/members/{user_id}
```

The two placeholders in braces are replaced with the ID of the Workspace and the ID of the User whose role is changing. The new role travels in the request body.